# Migration memo: old assumptions about Claude Code background sessions

This memo is for anyone whose habits formed on Claude Code before v2.1.203. It covers background sessions, the conversations that keep running without a terminal and appear as rows in agent view (`claude agents`, research preview).

**Old assumption: effort is locked when a session is dispatched.** For effort inherited from the `effortLevel` setting, v2.1.203 changed this. The session began following later edits to the setting, so changing it can affect sessions you already dispatched.

**Old assumption: only creating or checking out a pull request links it to a session.** Version 2.1.205 widened the triggers. Using `gh` to edit, comment on, close, or mark a pull request ready also produced a link. So did a push from a local branch whose name doesn't match, and a creating command whose output went past the inline limit.

**Old assumption: any turn can send a row back to `Working`.** In v2.1.205, a turn with no readable text began leaving the previous state untouched.

**Assumption from the v2.1.208 period: setup commands don't work in the background.** Version 2.1.208 refused `/install-github-app`, the `/mcp` settings list and its authentication actions in background sessions, with a message naming the alternative. Version 2.1.213 permitted them while a terminal is attached. Two `/model` behaviors belonged to v2.1.208 alone: the picker was refused, and a typed `/model <name>` changed only that session, leaving your default model unsaved.